The Usage and Cost Analytics API answers three kinds of question about an organization's Claude activity. Attribution shows which workspace, API key, model, service tier, user or service account drives spend. Ranking orders consumers by tokens, requests or cost. Time series split results into daily, hourly or per-minute buckets. The API is in beta, and for Claude Console organizations its data is similar to what the Console's Usage and Cost pages show.